Before each leadership meeting, Tomás, an operations lead, is asked the same questions: how many people work here now, how many have left, and how healthy the organization looks overall. He has been assembling the answers by hand in a spreadsheet and rewriting the summary every time.

In Claude Cowork, the skill for this is `/people-report`, part of the Human Resources plugin. It generates four kinds of report: headcount, attrition, diversity and org health. Tomás adds the Human Resources plugin, then opens `/people-report` in Cowork and asks for the report he needs, such as attrition. The same plugin also has `/performance-review`, which serves a different need: structuring an individual's review. Where an admin manages plugins, Tomás may find that the Human Resources plugin is not available to him yet.